Two Claude API requests with identical tools, system prompt and messages can still differ as far as prompt caching is concerned. The reason is that how Claude is configured to think, and at what effort level, belongs to the prompt. A developer designing a cached workflow should therefore treat the whole cache as lost whenever one of three values changes between requests: top-level effort, the thinking budget or the thinking type.